Skills that never load in the Claude for Office add-in can come from a bootstrap handler (the per-user config endpoint) that works correctly. The claude-for-msft-365-install plugin describes the case: the handler returns presigned skill URLs, but the bucket behind them has no cross-origin configuration. Because the add-in fetches from inside a browser, the blocked responses never reach it. The fix is CORS on each URL in the response, such as `skills[].url` and `mcp_servers[].url`, in addition to the handler, with `Access-Control-Allow-Origin: https://pivot.claude.ai`.